Customer-managed encryption keys count among the data settings that block connector submission in the Claude Console. If your Console organization has such a key, you can't submit connectors there for sign-up from your connector, the beta feature that displays a **Continue with Claude** dialog box in Claude when someone adds your connector. The way forward is to contact Anthropic support.